**Questions and answers on the Hubstaff MCP server**

*What is the Hubstaff MCP server?*
It is the server presented on Hubstaff's page in the Claude marketplace. Its purpose, as that listing states it, is to let AI tools understand workforce data and work with it in real time.

*How many tools does it provide?*
The listing names five tools: `call_endpoint`, `describe_endpoint`, `list_endpoints`, `list_organizations` and `record_feedback`.

*Is there a pattern in the tool names?*
Each name joins a verb to a noun with an underscore. The verbs are call, describe, list and record, and list is the only one used twice, in `list_endpoints` and `list_organizations`. Endpoints are the most frequent noun, appearing in three of the five names, while organizations and feedback appear once each.

*Which analyses does the listing mention?*
Productivity trends can be analyzed, workload imbalances can be identified, and operational insights can be surfaced, the Hubstaff listing says.

*How do people interact with the data?*
Two routes to Hubstaff data are named on the marketplace page, natural language and agent workflows.

*Does the listing say how current the data is?*
It uses the phrase "in real time" for the way AI tools understand and work with workforce data through the Hubstaff MCP server.